**What a Claude Code mod puts on screen with**

Suppose a mod author wants to show a line of words, a button to press, a field to fill in, or a diff. Claude Code supplies ready-made parts for each of these, and a mod assembles its interface out of them. The parts are called elements. Text, boxes, buttons and fields cover the basics, while a small number of elements take content such as Markdown, source code or a diff and do the formatting on the mod's behalf.